The manual invocation procedure in the command-development skill's testing guide (Anthropic's plugin-dev plugin) has five steps. Start Claude Code with `claude --debug`. Look for the slash command in the `/help` list. Invoke it without arguments and check for a reasonable error or behavior. Invoke it with valid arguments and verify the expected behavior. Finally, check the debug logs for errors or warnings.

```bash
claude --debug
> /help
> /my-command
> /my-command arg1 arg2
tail -f ~/.claude/debug-logs/latest
```